**When a plugin's allow silently settles a prompt**

A person's installed Claude Code plugin can answer allow over an unnamed, host-less permission ask, with no notice, only when none of several conditions applies. Managed permission policy blocks it. So does running in a cloud session or in one its starter holds to auto, a host restricting personal config, `permissions.disableBypassPermissionsMode` set through `--settings`, or a failed read. This kind of ask is called the plain prompt, and the conditions for holding it are enforced by the sec-default mod.